The error code `sandbox_egress_restricted` concerns where a Plugins API request was sent from. The Plugins API, available to Claude Enterprise organizations only, returns it with status `403` when the request came from a sandbox in which Claude runs code and that sandbox has restricted network access. The fix is to send the request from outside the sandbox.